If Claude's last response does not show up in the external editor after you press `Ctrl+G` in Claude Code, check where the setting was saved. A `settings.json` file has no effect on this feature, because the key is read from `~/.claude.json`. The `/config` row for it is called **Show last response in external editor**, and the matching entry in the file is `{"externalEditorContext": true}`.